**Q: I found the policy for Claude Code in the desktop app, but no key with "Cowork" and "enabled" in its name. Which one switches Cowork off?**

The key you want is `secureVmFeaturesEnabled`, which enables Cowork access in Claude Desktop. Its counterpart for Claude Code access in desktop is `isClaudeCodeForDesktopEnabled`. Both are Booleans that default to true, so set a key to false when you don't want that access enabled. Administrators on Team or Enterprise plans deploy them as system policies, through a configuration profile for `com.anthropic.claudefordesktop` on macOS or through Group Policy or Intune on Windows. This machine-wide Windows example keeps Claude Code enabled and disables Cowork:

```powershell
Set-ItemProperty -Path "HKLM:\SOFTWARE\Policies\Claude" -Name "isClaudeCodeForDesktopEnabled" -Value 1 -Type DWord
Set-ItemProperty -Path "HKLM:\SOFTWARE\Policies\Claude" -Name "secureVmFeaturesEnabled" -Value 0 -Type DWord
```